**Q: How do I do a fair side-by-side of Haiku, Sonnet and Opus in Python?**

Send the same prompt with the same `max_tokens`, and change only the `model` field. This loop calls the Claude API once each for Claude Haiku 4.5, Claude Sonnet 5 and Claude Opus 5. Here `client` is your API client and `prompt` holds your test text:

```python
models = ["claude-haiku-4-5", "claude-sonnet-5", "claude-opus-5"]

for model in models:
    response = client.messages.create(
        model=model,
        max_tokens=300,
        messages=[{"role": "user", "content": prompt}],
    )
    print(model, response.usage)
```

You'll get three sets of numbers. `response.usage` reports each call's input and output tokens, which your bill is calculated on. Watch the latency of each request too, and compare the quality of the three answers.